A Claude conversation can return successful responses after a cleanup and still carry the removed text. Claude's reasoning is stored in `thinking` and `redacted_thinking` blocks whose contents are closed to reading and editing, so nobody can confirm that a secret, injected text or personal data due for deletion is absent from them. The remedy is deletion, starting from the first place the text showed up and covering every later block; text that sat in `system` or `tools` means every block goes. Sending `prefix_mismatch_behavior: "drop_block"` falls short here, since it leaves those blocks in the saved history.